A forum moderation bot reads a verdict from the very start of each reply, expecting `ALLOW` or `REMOVE`. After moving to Claude Opus 5.6, the developer replaced the old hand-written reply opening with an instruction to begin with the verdict, and left the parser untouched.

The parser needs a safeguard. The old opening was a prefill, an `assistant` message placed last in `messages`, and it fixed how the reply started. Claude Opus 5.6 doesn't accept a prefill. An instruction in the system prompt (the `system` field) gives no such guarantee, so code should check the response's text. In Python, with `message` as the Messages API response:

```python
text = next(block.text for block in message.content if block.type == "text")
if not text.startswith(("ALLOW", "REMOVE")):
    raise ValueError("unexpected format")
```

Where a JSON reply suits the bot, structured outputs with an `enum` can limit the verdict to fixed options.